A furniture restorer has just added a new business tool to Claude through `build-connector`, the skill that Anthropic's Small Business plugin offers for tools that aren't connected or listed. Now she asks whether the newcomer gets special treatment at month-end, or whether it lets Claude act without asking her.

The plugin's close-month skill, which closes the books, forecasts cash and publishes a close packet, settles both points. Once the connection exists, the tool joins the skill like any other optional connector, alongside ones such as Gusto, PayPal or Shopify, and it falls under the same approval gates. Those gates are the points where Claude waits for the owner. The forecast does not start until she signs off on the close, a suspected duplicate is not deleted without her explicit confirmation, and the packet is not sent to an accountant without her approval.